The version list is the evidence for a failed Create a version call in the Claude Platform Plugins API. List the plugin's versions and narrow them to those newer than the `latest_version_id` that you recorded before uploading. With no recorded ID, narrow them to the versions created since your first attempt. If one of these is yours, meaning that its `created_by` is an `api_actor` with your key's `api_key_id`, continue with that version. Compare `release_notes` as well when several runs share the key.